A developer looking for a suffix-free OAuth scope to manage Zoom Phone sites will not find one in the Zoom plugin's reference tables. Whether the call lists sites, updates a site setting or removes a site's customized outbound caller ID numbers, the only choices shown end in `:admin` or `:master`. This holds for every row of the Sites group in `skills/oauth/references/granular-scopes.md`, part of the partner-built Zoom plugin in Anthropic's knowledge-work-plugins repository.